**Code review: error handling in two Go streaming functions for the Claude API**

A pull request adds two pieces of code built on the Anthropic Go SDK. The first counts events on a plain Messages API stream.

```go
stream := client.Messages.NewStreaming(ctx, anthropic.MessageNewParams{
    Model:     "claude-opus-5-6",
    MaxTokens: 64000,
    Messages: []anthropic.MessageParam{
        anthropic.NewUserMessage(anthropic.NewTextBlock("Write a haiku")),
    },
})
count := 0
for stream.Next() {
    _ = stream.Current()
    count++
}
```

**Approved:** the request itself. `client.Messages.NewStreaming` receives a context and `anthropic.MessageNewParams` with a model, a token limit and one user message. Looping on `stream.Next()` and reading `stream.Current()` is also the right way to walk the events.

**Change requested:** the stream is never closed. Add `defer stream.Close()` immediately after the stream is created.

**Change requested:** nothing looks for a stream error. After the loop, add `if err := stream.Err(); err != nil { log.Fatal(err) }`.

The second piece consumes a beta streaming tool runner, the helper from `client.Beta.Messages.NewToolRunnerStreaming` that executes tool calls for the program.

```go
for events, _ := range runner.AllStreaming(ctx) {
    for event, err := range events {
        if err != nil { log.Fatal(err) }
        fmt.Print(event.Delta.Text)
    }
}
```

**Change requested:** the outer error is discarded. The runner yields an error at both levels, so the outer loop should read `for events, err := range runner.AllStreaming(ctx)` and test `err` before entering `for event, err := range events`.

Note for the author: the two APIs place their error checks differently. The plain stream's error is read from `stream.Err()` when the loop has ended, while the runner's errors arrive as the second value of each range loop.